**Multi-turn agent on Claude Opus 5.6, replaying thinking blocks each turn. Am I free to patch an earlier turn, say to fix a typo?**

Leave it as it is. When a Messages API request to Claude Opus 5.6 includes thinking blocks, meaning the `thinking` content blocks from the model's previous responses, the earlier turns of that conversation must be sent back unchanged. A request that edits them can return a 400 error. The rule applies whichever model you migrated from, and it's one of the first things to check even when you're coming from Claude Opus 5.5. Before you switch to `claude-opus-5-6`, go through your code for anything that modifies earlier turns between calls.